**Running a pilot of the Claude Desktop migration to Claude Enterprise**

A migration of Claude Desktop from a cloud provider to Claude Enterprise is meant to reach a few computers before the whole fleet. The configuration change is the third of five steps, so two pieces of work precede the pilot.

**Before the change.** Review what is migrated and which security controls stop applying, since cloud provider controls have no effect in Claude Enterprise. Then prepare the computers and the organization's settings. Turn on the skills settings during preparation, because skills and user-uploaded plugins migrate only after that. If the plan is to move everyone, ask users to export the designs and slide decks they need now. Designs, decks, and design systems added on users' computers don't migrate, and they stay in the application-data directory of Claude (third-party), the app on the cloud provider.

**After the change.** Send pilot users their steps, and then check that each computer has finished migrating. Two areas are worth comparing against expectations:

- *Skills.* A missing skill may be excluded by rule. Skills with plugin components, skills with an unreadable header, and skills over about 10 MB or 200 files are not migrated.
- *Scheduled tasks.* Each should be on or off as it was before. Scheduled Code tasks in folders that Claude Code doesn't trust will be absent, as they don't migrate. Some scheduled tasks in the Claude tab can move to the cloud afterward, so a task may end up running somewhere new.